**Deferring computer use or browser use correctly**

To keep computer use or browser use tools out of Claude's context until tool search finds them, a developer cannot copy the approach used for a single tool. A `defer_loading` field at the top level of the toolset entry gets the Claude API request rejected. Each member tool takes the setting individually, in the `configs` object of the entry, and all enabled members must end up with a matching value. These rules govern `computer_toolset_20260801` and `browser_toolset_20260801`.